At budget time, the CTO of a real estate analytics company sees two engineers assigned to maintaining the software that drives their Claude agent. He asks whether that work makes the product any different from a rival's.

Anthropic's Applied AI team argues that for most organizations it does not: maintaining an agent harness is overhead that doesn't differentiate their product. Harnesses have to be tuned for certain model behaviors, and the team says primitives like compaction, tool execution and caching work differently on Claude than on other models. With Claude Managed Agents, Anthropic's suite of APIs for production-grade agents, the harness evolves alongside the model. According to the team, this lets developers focus on what will differentiate their agents, which it names as context management and domain expertise.